A host that accepts `ssh` from your terminal may still give trouble in Claude Desktop, so compare your setup with the known cases. On Windows, look for Kerberos, SSH certificates or `ProxyJump`. On macOS or Linux, check whether a `ProxyCommand` depends on AWS credentials or shell variables. The remaining cases are port forwarding, an entry whose `RemoteCommand` enters a container, and a remote Mac that talks to other devices on its local network. If you rule out all five, the next step is to collect Desktop's logs.